**Q: I found `%APPDATA%\Claude` on a Windows machine and assumed that was the whole Claude Desktop data folder. Am I missing any?**

Possibly. When Claude Desktop moves its data to another folder, it can leave an older copy behind, so check every one of these on Windows:

* `%APPDATA%\Claude`
* `%LOCALAPPDATA%\Claude-Data`, along with the folders inside it
* `LocalCache\Roaming\Claude` and `LocalCache\Local\Claude-Data` under `%LOCALAPPDATA%\Packages\Claude_pzs8sxrjxfjjc`, used by the installer downloaded from Anthropic
* The same two subfolders under `%LOCALAPPDATA%\Packages\AnthropicPBC.Claude_fnn82j28hfe8t`, used by the Microsoft Store version

On macOS, the data folder is `~/Library/Application Support/Claude`. Code tab transcripts are stored separately, in `~/.claude/projects/`, where `~` means `%USERPROFILE%` on Windows.